Writing a project's first `CLAUDE.md` from a blank page isn't necessary, because Claude Code can produce a starting version by exploring the code itself. The generated file describes how to build and test, outlines the structure, and records the conventions found along the way. It is only a draft, so read it, strip out mistakes, and then commit it. Allow around five minutes, and begin by typing `/init` in the project.